**The life of a capped session, from first request to resumption**

Follow one Claude Managed Agents session (beta) that was created with a budget, a hard dollar cap on its spend.

*While it works.* A meter called list cost climbs from three sources. Model tokens are priced at the list price of whichever model served them, web searches cost $10 USD per 1,000, and running time costs $0.08 USD per hour.

*At each step.* Ahead of every model request, the platform looks at the list cost consumed so far. If the total is under the cap, the request goes out and runs to completion, because the platform does not stop a request partway through.

*At the cap.* Once the total has reached the budget, every thread in the session halts before its next request. The event stream then shows a fixed sequence. First, each pausing thread emits `session.thread_status_idle` with a `stop_reason` of `budget_reached`. Next comes `session.usage`, which carries cumulative usage and list cost. Immediately after it, `session.status_idle` arrives, also with `budget_reached`. Any open workflow run that is not yet idle receives a `workflow_run.status_idle` event as well.

*During the pause.* The session is idle, not terminated. Its history and its sandbox are kept, just as they are for any other idle session.

*Afterward.* A session update that changes or removes the budget resumes the work that the budget paused, with no further action from the client. A changed cap is accepted only if it is strictly greater than the list cost already consumed; otherwise the update returns a 400 error.